**Should a pipeline fail only on exit code 2?**

No. A build step that tests Claude API preserved thinking, for example on Claude Haiku 5.5 conversations whose thinking blocks depend on unedited history, should fail on anything other than zero. Two means that one or more conversations broke, one means that a conversation was inconclusive, and zero means no break. These values are not ordered by severity. They belong to the Python replay script `drop_block_probe.py`. Its companion `prefix_diff.py`, which diffs consecutive requests, has a different convention and exits 1 for any mismatch or chain break.